**I got a `503` while tagging a Claude project, and the Compliance API Activity Feed shows nothing for it. Safe to conclude the tag wasn't set?**

That isn't safe. If a request returns a `503` error but did make the change, the Activity Feed might have no activity for it. Read the project's tags with `GET /projects/{claude_project_id}/tags` to see their state.

Normally, each project tag request in the Claude Admin API (beta) that changes something adds one activity to your organization's Compliance API Activity Feed. Its `type` is `claude_project_tags_updated` when tags are set or removed, and `claude_project_tag_key_values_updated` when a value is added to a tag key's list.